**Our plan after the pilot is to give Claude Code to one team per month. That's the approach Anthropic suggests, isn't it?**

No, Anthropic suggests a different launch. Its guide "Scaling agentic coding across your organization" recommends uniting the organization with a kick-off hackathon "rather than a phased rollout that leaves teams waiting their turn." At the hackathon, the developers from the pilot group become mentors, sharing prompts and techniques while everyone learns together. According to the guide, this creates network effects that accelerate adoption and organic learning. It adds a lighthearted tip as well: ordering pizzas staves off hunger and drives participation.